**Preparing for the fold before any code changes**

Turning a subagent into a skill and tools in one main agent, which Anthropic's single-agent-loop-kit calls a fold, depends on knowing what that subagent's prompt contains. The kit gathers this knowledge early. During the audit, when no code is changed, Claude goes through each agent's prompt, without skipping the router that sits in front of the subagents, and records what the fold will need. The place for those records is the plan's "Prompt notes" section, and the instruction belongs to Step 0 (Audit) of the kit's skill.